**How do I find out when a stored Agent SDK session was created, what the user first asked, and how big it is?**

Call `get_session_info()` from the Python Claude Agent SDK (v0.1.51 and up) with the session ID and the project directory. The object it returns includes `session_id`, `summary`, `first_prompt`, `created_at` and `file_size`. Watch the units: `created_at` is a timestamp in milliseconds, so it needs dividing by 1000 for `datetime.fromtimestamp`, and `file_size` is a count of bytes.

```python
from datetime import datetime
from claude_agent_sdk import get_session_info

info = get_session_info(session_id, directory=DEMO_DIR)  # DEMO_DIR: the project directory
print(f"Session: {info.session_id}")
print(f"Summary: {info.summary}")
print(f"First prompt: {info.first_prompt}")
print(f"Created: {datetime.fromtimestamp(info.created_at / 1000)}")
print(f"Size: {info.file_size:,} bytes")
```